**Q: My repo sits under a folder with a space in its name. I'm guessing the apply command in the Claude Security plugin's patch note still works if I paste it. True? And what else is in that note?**

True. The report path in the apply command is shell-quoted, so a space in a parent directory's name keeps the command pasteable.

The note is the `F<n>.md` file, named for a finding id such as `F1`, in `<report dir>/patches/`. When a patch was written for the finding, the note carries:

- the trust label, verified by a panel of agents
- the summary
- the claims
- the diffstat
- the tests run
- the `git apply --check` outcome
- how to apply the patch